Why would a Claude Messages API integration be charged for a cache write on each request and never record a read? Check what the marked block contains. If blocks 1 through 5 are fixed system context and block 6 carries a timestamp with the user message, marking block 6 folds the timestamp into the prefix hash, which then changes every time. Walking back over blocks 5 to 1 does not help, because those positions were never written. The common cause, in short, is a `cache_control` breakpoint on per-request content.